The Spend Limits API does three jobs for a Claude Enterprise organization. It sets a spend limit on each member, it shows where a member's limit is inherited from, and it lets admins review or act on members' requests for a higher limit. These jobs are spread over eight endpoints, grouped under two resources named spend limits and spend limit increase requests. Availability has a hard boundary: Claude Platform (Claude Console) organizations cannot use the API.